**Q: My Claude Code mod opens a `Pane` above the prompt. I took `bodyRows` to be its fixed height, but the pane is shorter than that. And can I get more room?**

Above the prompt, `bodyRows` is a ceiling rather than a fixed height. In your `ui.render` hook, that placement shows as `e.props.placement` being `'inline'`. An inline pane grows along with the tree of elements you return until it reaches a limit, and `bodyRows` is that limit. A tree taller than the pane scrolls as a whole.

To ask for a different limit, use the `rows` field of `$.ui.open`.

The meaning differs for a pane beside the transcript, where the placement is `'dock'`. There, `e.props.scroll.bodyRows` is the number of rows the pane has for your tree.